ClaudeTag Slack workspaces can be read, updated and listed from the Anthropic Go SDK, but the workspace service offers no method to create or delete one; ClaudeTag Slack channels do have `New` and `Delete`. A single workspace is addressed at /v1/organizations/claude_tag/slack_workspaces/{id}, with GET to read and POST to update, each yielding `*anthropic.BetaClaudeTagSlackWorkspace`. The beta methods are `Get`, `Update` and `List` on `client.Beta.Organization.ClaudeTag.SlackWorkspaces`.

```go
// getParams: anthropic.BetaOrganizationClaudeTagSlackWorkspaceGetParams
workspace, err := client.Beta.Organization.ClaudeTag.SlackWorkspaces.Get(ctx, id, getParams)

// updateParams: anthropic.BetaOrganizationClaudeTagSlackWorkspaceUpdateParams
updated, err := client.Beta.Organization.ClaudeTag.SlackWorkspaces.Update(ctx, id, updateParams)
```